**Should each update resend the whole log?**

No. While an async tool call on the Claude API is in progress, an application that has already delivered the first part of a log sends just the lines that came after it. Only the job ID appears again. The text should also tell Claude that the job is still underway, as in `Job 12: 120 of 228 tests done so far.` These are the rules for writing the `content` of a running late result, the `tool_result` that carries `"status": "running"`.